Blast Radius is a Claude Code mod that measures what a risky shell command would touch, and it follows a change of folder earlier on the command line. If the line moves first with `cd dir &&`, `pushd`/`popd` or `git -C dir`, the mod takes its measurement in that folder. It also respects parentheses: a `cd` written inside `( ... )` applies only within them, just as it does in the shell.